# How to manage messages between Claude Code sessions

Claude Code sessions can message each other, including across computers. These steps reflect changes made in version 2.1.361 (January 6, 2027).

1. **Choose how long exchanges may run.** The limit on exchanges between sessions on different computers changed from 10 round trips to 30 days. Open `/config` to pick the number of days.

2. **Decide whose setting wins.** For `crossSessionInbound` and for `isolatePeerMachines` (which asks you before Claude messages your sessions on other computers), managed settings and `--settings` were given priority over a value that a repository shares. To set the repository's value aside, use `.claude/settings.local.json`.

3. **Give a standing answer once.** "Always deliver" and "stop asking" were changed to survive a switch to bypass mode, a `/cd`, or a change to a folder's settings.

4. **Read a held message before deciding.** The prompt for a message held from another Claude session was improved to show as much as fits. Press Ctrl+O for more. Any key or click restarts the `dialogExpiry` wait.

5. **Expect replies to queue under load.** When many messages arrive, Claude was changed to finish its current task and let scheduled tasks start before answering.

If you pause work by stopping a running background agent with `x`, Ctrl+X Ctrl+K or a task's Stop button, send another message when you are ready. After 2.1.361, Claude can then resume the agent instead of starting over.